A yoga studio streams classes on Zoom, and its contract programmer wants the bot to capture the instructor's camera. She has written a class that saves frames, but nothing yet connects it to that participant.

The connection is a renderer. In the Zoom plugin's "High-Level Scenarios for Meeting SDK Linux" guide, part of a partner-built plugin in the anthropics/knowledge-work-plugins repository, a bot that has joined and started raw recording makes three calls:

```cpp
IZoomSDKRenderer* video_renderer;
createRenderer(&video_renderer, new VideoRecorderDelegate());
video_renderer->setRawDataResolution(ZoomSDKResolution_720P);
video_renderer->subscribe(user_id, RAW_DATA_TYPE_VIDEO);
```

`createRenderer` takes the address of an `IZoomSDKRenderer*` along with the delegate, here `VideoRecorderDelegate`, a class derived from `IZoomSDKRendererDelegate` that handles incoming frames. `setRawDataResolution` asks for 720p. Finally, `subscribe` names the participant through `user_id` and the kind of data through `RAW_DATA_TYPE_VIDEO`. For the studio, `user_id` would be the instructor's.